**Interview questions on Claude's fast mode, with strong answers**

Fast mode is the Claude Platform option that produces output tokens more quickly from supported models.

**"You have a Messages API service and a Managed Agents agent. How do you enable fast mode in each?"**
The value is `speed: "fast"` in both. The service sets it on each request, while the agent gets it on its model object.

**"Is that field always enough?"**
No. First verify that the model has fast mode on the platform in use, then see whether a beta header is required. For some models, Messages API requests must also send `fast-mode-2026-02-01`.

**"Name the models and their status."**
There are five. Fast mode is available for `claude-fable-5-2`, `claude-mythos-5-2` and `claude-opus-5-5`. It is in research preview for `claude-opus-5`. For `claude-opus-5-6` it is available on Claude Models on Google Cloud, in both the Anthropic managed and Google managed versions.

**"How long does approval take for Claude Opus 5.5?"**
There is nothing to approve. Claude Opus 5.5, Claude Fable 5.2 and Claude Mythos 5.2 come with a default fast mode rate limit in the Start, Build and Scale usage tiers, so no access request is needed. An organization in the Evaluation tier can use fast mode with those models after it moves into one of those tiers.

**"Does the faster setting affect zero data retention?"**
Fast mode is ZDR eligible, and ZDR applies regardless of speed, since requests go to the same Messages API endpoint. A complete answer adds that restrictions apply to Covered Models.